`name` is treated differently on two message roles in the Claude API's OpenAI SDK compatibility layer. On a `tool` message, it is ignored, while string content, `text` parts, and `tool_call_id` are fully supported. On a `function` message, `name` is required but its value is ignored, and string content is fully supported.